**Questions and answers: saved instructions under several linked organizations**

*Which Compliance API call shows what members have told Claude to do by default?*

`GET /v1/compliance/organizations/{org_uuid}/user_preferences`, where `{org_uuid}` is the organization's `uuid`. It reports two saved texts for each current member. `conversation_preferences` holds **Instructions for Claude** from claude.ai, and `cowork_global_instructions` holds **Global instructions** from Cowork. The endpoint is in beta and serves Claude Enterprise organizations only. The Compliance Access Key needs `read:compliance_user_data`. Without that scope the call returns 403 Forbidden, and `read:compliance_org_data` is no substitute.

*One person belongs to two Claude Enterprise organizations. Will the two responses differ?*

No. Both values are saved on the account and not on the membership, so identical text comes back under each Claude Enterprise organization that the person belongs to. A repeated record is expected.

*How do I look at that one person only?*

Add the person's ID to `user_ids[]`, which takes up to 10 IDs:

```bash
curl --fail-with-body -sS -G \
  "https://api.anthropic.com/v1/compliance/organizations/91012d09-e48b-438e-a489-1bebfd8fa6f9/user_preferences" \
  -H "x-api-key: $ANTHROPIC_COMPLIANCE_ACCESS_KEY" \
  -H "anthropic-version: 2026-10-21" \
  --data-urlencode "user_ids[]=user_01WxYzAbCdEfGhJkMnPqRsTu"
```

*What comes back?*

A `data` array, plus `has_more` and `next_page`. Each record nests `id` and `email_address` inside `user` and carries the two instruction fields beside it.

*Why might a current member be absent?*

The default list includes only members who set at least one of the two values and whose instructions are not withheld. The endpoint withholds instructions for some members whose accounts were involved in a domain claim or a move of personal data. Sending `include_unset=true` lists every current member and shows `null` for both unset values and withheld ones. The `user_ids[]` filter works on either list.